**`allowedEgressHosts` on a device with only a local configuration file**

`allowedEgressHosts` normally produces the network sandbox that limits shell commands in Claude Desktop Code sessions. On a device whose only Claude Desktop configuration is the local configuration file, two states of this setting can leave both the network sandbox and the filesystem sandbox off. The first is leaving `allowedEgressHosts` unset. The second is a list in which every entry is an object.